A real estate agent knows exactly what he wants for a new listing: his walkthrough footage, three exterior photos, and the address written on screen. What he lacks is any idea of how to build that on an editing timeline.

The Claude marketplace plugin Picsart Media Studio takes the description itself as the input. Its listing says it turns plain-language requests into editable scenes, a scene being the result that the user can refine and render again.

The listing names what a scene can be made from: the user's clips and photos, Picsart Drive files, text, and built-in templates, looks, and transitions. The agent's footage and photos count as his own media, the address is text, and the plugin's built-in templates, looks, and transitions supply the rest. He writes the request to Claude in ordinary sentences.